Anthropic's Mercado Libre case study on Claude Code reports productivity figures for Q2 2026. In that quarter, Mercado Libre's code submissions rose 110% year over year, merged code rose more than 100%, and deployments rose nearly 75%. The case study says that quality improved at the same time, with rollbacks down year over year.